**Owner in the parent organization, yet Security posture is out of reach**

*So I'm an Owner in our parent organization, and I assumed that carried down to everything beneath it. But I can't see the Security posture page for one of our organizations in claude.ai. Bug?*

That is the expected behavior. The role that grants access to an organization's Security posture page has to be held in that organization itself, and a role in its parent organization doesn't count. The rule covers every source of access: **Owner**, **Primary owner**, a custom role with **Owner access**, and the **Can manage** and **Can view** settings in a custom role's **Security posture** row. A member whose roles in the organization give none of this access cannot see the page. You need one of those roles in the organization whose page you want to open.